Claude's verification-code finding, which locates a two-step verification code in a connected app and fills it with the user's OK, works in three browsing environments: the built-in browser in Claude Cowork, Claude in Chrome, and the cloud browser. Plan type limits that list. According to Anthropic's Claude changelog of December 18, 2026, Team and Enterprise plans don't include the cloud browser.